The night crew at an aquarium posts to a tank-systems channel in Slack only a few times a month. A developer scheduled a daily "ping" message, hoping that some activity would keep Claude paying attention.

Claude Tag's reply mode, which sets how Claude takes part in a channel, addresses this directly. Under `automatic` (**Respond automatically** in claude.ai), Claude reads the channel and replies when it can help, but it can stop reading a quiet or busy channel on its own. The mode `always_awake` (**Always awake**) acts the same way, except that Claude doesn't stop reading on its own.

With the Claude Tag API (beta, Claude Enterprise organizations only), send this to Update Slack Channel:

```json
{"settings": {"reply_mode": {"type": "always_awake"}}}
```

Only a channel stores a reply mode, and `always_awake` might not be available in a given channel. Storing `automatic` restores the default behavior.